**Q: Claude Security action, `fail_on: never`. Can the job still fail?**

It can. The `fail_on` input picks which findings fail the pull request job, and `never` means no finding does. Problems with the scan itself are handled separately. Even under `never`, the job fails when the scan:

- fails,
- runs outside auto mode,
- reports less than the job's `scan_effort`, or
- leaves no complete report, unless the pull request changes no files.

Two other cases, an unverified report and a scan that lost agents, fail the job under every `fail_on` value except `never`. Incomplete coverage does not always fail it: a scan of a sparse checkout, or a scan that skipped a top-level folder, can still pass.